Running vulnerability discovery across a codebase involves reading the threat model, dividing the target into focus areas, and sending parallel review agents into each area. In the repo that Anthropic released with its May 2026 guide "Using LLMs to secure source code," one skill performs this sequence, starting from the `THREAT_MODEL.md` file and ending with structured findings that later steps take in directly. That skill is named `vuln-scan`.